Turning on identity provider management after Claude Tag channel managers were added (Enterprise plan) affects their access at the next sync. That sync sets every member's level from the group mappings, so managers who had been moved to **Custom roles** by hand show **Not in effect** until a mapped group covers them. The channel's manager role and its group are kept, which means the managers don't have to be added again.